Can a hand-written HTTP request reach the Claude API without an API key? It can, provided the developer is signed in to the `ant` command-line tool. The access token behind that sign-in is accepted as a bearer token, whether the request comes from `curl` or from a different HTTP client. The sign-in being reused is the one created by `ant auth login`. This approach isn't the one for CI jobs, where Workload Identity Federation is used.